Learning about trouble the next morning isn't enough for the developer of an auction-house cataloging agent. She also wants to limit where the agent's sandbox can connect, hide its keys from it, and vet actions up front.

Risk detection in self-hosted Claude Managed Agents covers the daily review of what agents did. Three other controls can be used together with it, and each matches one of her goals:

- The **egress gateway** limits the hosts that sandboxes can reach.
- **Credential vaults** keep credentials out of the agent's prompt and sandbox.
- **Permission policies** decide each tool call before it runs.

The combination is useful in both directions. A permission policy may allow a call that turns out to be harmful, which risk detection can report, while Claude Haiku 5.5, the reviewing model, can miss risky behavior.